A product manager for a documentation-search assistant sees the per-case costs from a comparison of Claude models and effort levels. The numbers are higher than she expects from production, where the long system prompt is cached.

The readings are cache-cold. Each cell in the walk pairs one model with one effort level, and cells cannot be counted on to share the prompt cache. The cache is per-model, and on the Messages API the top-level effort setting shapes the rendered prompt. Production cost will therefore be cheaper than walk cost by the cache rate.

Her team has two options. They can warm each cell's cache before measuring it, checking that `cache_read_input_tokens` is nonzero in responses. Or they can leave the cells cold and annotate the readings as such, so that nobody quotes them as production cost.